**Q: Which parts of building a presentation should I give Claude, and which should I do myself?**

Give Claude the heavy lifting. In Claude.ai, let it quickly outline the important sections of your research, which saves the time you might otherwise spend copying and pasting content. Once the first pass exists, keep using Claude for larger structural changes, such as restructuring the content. Colors and smaller details are the part to tweak yourself. If the Canva connector is connected and Claude generated the deck through it, you can open the slides directly in Canva and make those small adjustments there.